**Q: I'm sponsoring our Claude pilot but not running it day to day. How often should I talk to the teams, and what should I expect to see?**

Weekly. Anthropic's Claude adoption roadmap for financial firms recommends scheduling weekly check-ins with pilot teams because they surface edge cases fast, and you want to hear about those while they are fresh and in time to course-correct before a wider rollout. Another pilot-phase action it lists is demoing wins to adjacent teams.

The signs to expect during this phase are measurable time savings, champions (the pilot team members) building and scheduling custom skills, and pull from other teams.